**The 80% threshold for a full re-read**

At 80% or more of sections finished, a document being written with Claude is due for a complete read-through. Claude looks for passages that repeat or contradict each other, for breaks in flow and consistency from one section to another, for "slop" or generic filler, and for sentences that carry no weight, and then it gives the user feedback. These instructions come from the Near Completion step of doc-coauthoring, a skill in Anthropic's anthropics/skills repository on GitHub.